The capitolato skill is part of Plintify, a Claude plugin for Italian construction documentation. Its topic is the capitolato speciale d'appalto, the special tender specifications, approached the way a designer (progettista) writes them. According to the plugin's Claude marketplace listing, the skill covers the contract schema (schema di contratto) and the two-part capitolato of Allegato I.7, art. 32, of D.Lgs. 36/2023, and it addresses each item of the price list (elenco prezzi).